Which ceilings kill a job, and which only slow it down? A developer writing the on-call runbook for a board-game rules database needs that distinction.

The database relies on dynamic workflows in Claude Managed Agents (beta). A workflow run is one execution of a program that the agent wrote to run many other agents. Two limits are fatal. If the workflow asks for more than 1,000 agents over the run's life, the server starts no further agent and the run ends with `thread_limit_error`. If the run reaches its lifetime, 24 hours by default or whatever the agent set, it ends with `timeout_error`.

The limit on simultaneous work is harmless by comparison. With 64 threads working at once, a figure the API doesn't guarantee, the run creates no more until one finishes. The runbook can treat that case as a wait.